**Q: Picking a deployment type for Claude in Microsoft Foundry. What does US Data Zone Standard do to the price?**

It adds a 1.1x multiplier. On Claude in Microsoft Foundry, deployments hosted on Azure that use the US Data Zone Standard deployment type carry the same multiplier that the Claude API charges for US-only inference (`inference_geo: "us"` on Claude 4.6 and later models).

What differs is how you select it. The `inference_geo` request parameter isn't applicable on Foundry. For Azure-hosted deployments, the US Data Zone Standard deployment type is what keeps inference within the United States, so the multiplier follows from the deployment type and not from anything in the request body.